**I'm new to Managed Agents. I want to shelve a weekly job until next quarter. Should I archive it and bring it back later?**

Don't archive it, because you couldn't bring it back. For a scheduled deployment in Claude Managed Agents (the beta cron feature behind header `managed-agents-2026-04-01`), archive is terminal: the schedule stops and the deployment can no longer be modified. Pause is the reversible operation, and it fits a break of a quarter.

Both calls in the Python SDK, with `deployment` as your deployment object:

```python
# Reversible: unpause later
client.beta.deployments.pause(deployment.id)

# Terminal: schedule stops, no further edits
client.beta.deployments.archive(deployment.id)
```

The HTTP form of archive is `POST /v1/deployments/{deployment_id}/archive`. Save it for a job you are finished with for good.